Jun, a data analyst, has a vague feeling that AI saves him time on some jobs and costs him time on others. His instinct is to build a scoring spreadsheet with several columns to find out.

The "Mapping Your Current AI Use" exercise in Claude Academy's AI Capabilities and Limitations course asks for much less. After listing 4–6 specific tasks he used AI for in the last two weeks, Jun adds a single line beside each one. That line answers one question: did the output land on the first try, or did it need rework before it was usable? The course tells learners not to overthink this step, and a quick gut check is fine. An entry might read "drafted a summary of the quarterly sales figures: needed rework".